Marisol runs a small ceramics studio and keeps part of her savings in cryptocurrency on Coinbase. On Sunday evenings she plans her finances in Claude, and she is tired of switching apps to copy numbers into the conversation. She wants to see what she holds, what she bought earlier and what she paid in fees, all in one place.

The Coinbase connector, listed in the Claude marketplace on claude.com, covers this. It lets a user view their Coinbase account in Claude. Marisol can check her balances, her portfolios, her past orders and her fees. She can also look up Coinbase products and market prices. To set it up, she opens the listing at https://claude.com/marketplace/plugins/coinbase and selects "Add to Claude", which opens in a new tab. Access through the connector is read-only.